**Q: Where does the Claude Code Migration Kit record cost?**

In `migration/cost-log.tsv`. Every gate in the kit appends to that file. The log came out of Run 2, the C → Rust port on 2026-06-11, when RUN-NOTES.md recorded that cost was unreconstructable after the fact. The first version of the fix was not the last: in Run 3, also on 2026-06-11, the cost-log rows came out malformed. The kit's prompts were then changed to show a literal example row, giving agents an exact format to follow when they append to the log.